An effort sweep, meaning a comparison of results across effort levels, should be repeated when moving from Claude Mythos 5 to Claude Mythos 5.2 (`claude-mythos-5-2`). Two related tasks go with it. Cost and latency need new baselines measured on the new model. System prompts, skills and other instructions brought over from before need review against Anthropic's guidance on prompts and harnesses designed for earlier models.